The scope of Claude's chat search, which paid-plan users prompt to find details in earlier conversations, has two boundaries. Claude can search all chats that sit outside of projects, and it can search the conversations of an individual project, with those searches limited to within that specific project. Separately, Claude is designed not to search chats in which it has used the user's linked accounts in Personal Finance.